Silently capping an availability above 100% hides both the unscheduled overtime behind it and the problem with how the schedule was defined. An out-of-range value for any OEE component, whether availability, performance or quality, is therefore left as computed and shown together with its likely denominator cause, never clamped into the 0–100% range. That instruction to Claude comes from the sanity checks in `reference/oee.md`, part of the daily-production-report skill in the Claude for Manufacturing plugin.